Each morning, the operations engineer at a wholesale flower distributor opens the agent console just to see whether anything new was found. She would rather get a message in her inbox and skip the daily visit.

Risk detection in self-hosted Claude Managed Agents, the feature that checks the sessions of selected agents, can send email alerts. They depend on one earlier step: email has to be set up on the server first.

For a new setup, that means configuring email on the server, then selecting **Risk detection** in the console, clicking **Turn on risk detection**, unchecking any agents to leave out, and clicking **Turn on for all agents**. That last click starts the first check immediately, sending recent session content to the inference provider in calls billed to the distributor. Results also appear on the **Risk detection** page, with high risk first.